A Discord bot for a hardware hobbyist community signs each reply with the model behind it. Its author has been guessing at model switches from changes in writing style.

The stream itself reports the switch. The bot calls `claude-opus-5-6` on the Claude API with server-side fallback, a beta feature (header `server-side-fallback-2026-07-01`) that retries a refused request on another model inside the same call. One variable is enough to follow the author: set it at `message_start`, then overwrite it at every `fallback` block.

In the Python SDK, `stream` is the result of `client.beta.messages.create` with `fallbacks="default"` and `stream=True`:

```python
signer = None
for event in stream:
    if event.type == "message_start":
        signer = event.message.model
    elif event.type == "content_block_start":
        block = event.content_block
        if block.type == "fallback":
            signer = block.to.model
```

After the loop, `signer` holds the model that answered, unless the stop reason was `refusal`, which means that none did.